A farm-equipment dealer runs a parts-lookup assistant whose front process receives temporary tokens from a small issuing service. The developer must decide which AWS identity gets the permissions: the issuer's role or the assistant's.

For short-term API keys on Claude Platform on AWS, the permissions belong on the principal whose AWS credentials generate the token, which here is the issuer's role. It needs what API key authentication requires. That starts with the same IAM permissions as a principal that signs requests with SigV4, AWS's request-signing method, and adds one action for bearer tokens:

- `aws-external-anthropic:CreateInference` on the workspace, to call the API
- `sts:GetWebIdentityToken`
- `sts:TagGetWebIdentityToken`
- `aws-external-anthropic:CallWithBearerToken`, which allows API key authentication

If a request returns a 403 `permission_error` naming either STS action, the fix is to grant both actions to the IAM principal named in the error message.